**`cache_control` on the last tool: effect on reported usage**

`cache_control` on the last entry of a Claude Messages API `tools` array changes where tool tokens are reported. The first request writes the definitions to the prompt cache, and `cache_creation_input_tokens` reflects the token count of all of them. Once cached, the same tokens move: requests made within the cache lifetime list them under `cache_read_input_tokens` instead.